**Q: Does `validate-plugins` recheck the whole marketplace on each PR, or only what changed? Can I switch pieces off?**

It does some of each. In the `validate-plugins` action from anthropics/claude-plugins-community, step 11 (security and policy invariants) and step 20 (`claude plugin validate` on the marketplace) always run on the full marketplace file. Steps 30, 40 and 41 are diff-gated, meaning they look only at changed entries or folders, which keeps PR CI fast. Step 30 also has a `validate-all-external` mode for nightly drift detection.

Two inputs disable the per-plugin steps. `skip-external` turns off step 30, the external plugin check, and `skip-local-folders` turns off steps 40 and 41, the in-repo folder checks. Both default to `false`.